**Q: My eval runner writes `grade` as the string "PASS" or "FAIL". Will the claude-api skill's report handle that?**

It won't display the scores. The report expects `grade` as a `{metric_id: number}` dict, mapping each metric's id to a numeric score. With a metric whose id is `correct`, that looks like this:

```json
{"grade": {"correct": 1}}
```

Any other form shows up as missing values. The full viewer's Eval table puts dashes in the declared metric columns, and the lite report leaves the per-variant column blank. Change the runner's output and rebuild the report.

A blank column in the lite report has a second possible cause: every rep (repeated run of a case) finished with a non-ok `status`. Check the statuses if the column stays empty once `grade` is a dict.